The Azure-hosted form of Microsoft Foundry lists fewer models for async tools than any other platform. Its seven are Claude Haiku 5.5, Claude Sonnet 5, Claude Sonnet 5.5, Claude Sonnet 5.6, Claude Opus 4.8, Claude Opus 5, and Claude Opus 5.5. Async tools let Claude keep working on the Messages API after a slow tool call is answered as running. Apart from Claude Sonnet 5.6, these models appear on every other platform's list too, though Amazon Bedrock (bedrock-runtime) supports the feature through InvokeModel only, not Converse, and not in AWS GovCloud.